An engineering manager, Farah, wants two things from her team's agent logs: how often people rewrite Claude's proposed plan before accepting it, and which plans were passed up to a lead for sign-off. Her developer was about to compare plan text by hand.

The output of the `ExitPlanMode` tool in the Python Agent SDK, the tool that presents a plan for approval, reports both. `planWasEdited` is present and True when the user edited the plan before approving. `awaitingLeaderApproval` is present and True when a teammate sent the plan to the team lead for approval, and the optional `requestId` holds the ID of that approval request.

```python
def summarize(result):
    if result.get("planWasEdited"):
        print("User edited the plan before approving")
    if result.get("awaitingLeaderApproval"):
        print("Sent to team lead:", result.get("requestId"))
```

All three keys can be missing, so the code uses `.get()`.